**Small jobs and the models that suit them**

Mei maintains a data team's internal scripts. Her queue today holds one small, clearly described change to a report, several variable renames, a few extra log lines, and a regular expression that she wants explained. None of it needs deep reasoning.

Claude Code offers two lighter models for such a day. Sonnet is fast, capable, and cost-efficient, and it suits lighter, well-scoped tasks such as the report change. Haiku is the fastest and cheapest option. It fits quick lookups, simple edits, and high-volume scripted runs, along with mechanical work: renames, log lines, regex explanations, and boilerplate.

Mei can run `/model` to choose Sonnet for the report and Haiku for the rest. Names, versions, and availability change over time, so that command also confirms what her account has.